A search for detailed documentation of the Claude 2 or Claude 3 models should use the term "Model Card", because these two documents are not titled "System Card". Claude 2 models are covered at https://www.anthropic.com/claude-2-model-card. Claude 3 models, together with the 3.5 addendum, are covered at https://www.anthropic.com/claude-3-model-card. The full titles are Claude 2 Model Card and Claude 3 Model Card.